Reaching Claude from Python for the first time involves an account, a credential and a library. Sign up at https://platform.claude.com/ for the account, which is a Claude Console account. The credential is either an API key or an `ant` CLI sign-in. For the library, the Claude Platform quickstart creates and activates a virtual environment:

```bash
python3 -m venv .venv && source .venv/bin/activate
```

Inside it goes the Anthropic Python SDK, whose package name is `anthropic`:

```bash
pip install anthropic
```